Farmers message an irrigation assistant built on Claude Sonnet 5.5. Some questions need a weather lookup and some need none. The developer wants no long deliberation before the first word, and needs to know what the parser will receive.

For Claude Sonnet 5.5 (`claude-sonnet-5-5`), the Messages API value that turns thinking off is `"between_tools"`, allowed at `high` effort or lower. Thinking is Claude's reasoning before it responds, and this value removes the up-front part. Progress updates still arrive as thinking blocks, so code that handles the weather-tool requests has to expect that block type. A request with no tools returns only text.

With the Python SDK:

```python
client = anthropic.Anthropic()

response = client.messages.create(
    model="claude-sonnet-5-5",
    max_tokens=1024,
    thinking={"type": "between_tools"},
    messages=[{"role": "user", "content": "Define drip irrigation in one line."}],
)
```

With no thinking, Claude Sonnet 5.5 can skip a tool call that it needs, so test the lookups.